`order_by` picks the sort field for the beta Claude API endpoint `GET /v1/organizations/analytics/projects` (Get Project Usage; Claude Enterprise, `read:analytics` scope). It accepts `project_id`, which is the default, plus `attributed_list_price` and `estimated_overage_spend`; any other value returns 400. The two monetary fields work only with `starting_date`. When a request also has `group_by[]` or a filter on `rbac_group_id` or `user_id`, sending `order_by=project_id`, or sending `order` without `order_by`, returns 400.

```
GET /v1/organizations/analytics/projects?starting_date=2026-03-01&order_by=estimated_overage_spend
```